Anthropic expected people to describe checking Claude's work as a read-through for obvious errors, but among 129 Claude Academy participants that approach alone was in the minority, especially for technical tasks. Instead, 51% tested Claude's answers against official documentation, original documents, their own data, another person, or a different AI, and one in ten checkers layered multiple independent checks. Anthropic's Education Report "How people check Claude's work" lists this validation against an external source of truth as the most frequently reported discernment practice, discernment being concern for the accuracy and relevance of AI output.